**Q: I keep dozens of sessions in Claude Code's agents view and scrolling is slow. Are there shortcuts to search or skip around, and can I remap them?**

Claude Code 2.1.288, released October 2, 2026, added two shortcuts to the agents view: Ctrl+F finds a session by name, and Alt+↑/↓ jumps between groups. Both can be rebound in keybindings.json, and so can rename.

The same release changed what Enter does during a search. With Ctrl+F search or the `n:` filter (typed as `n:<text>`, it matches session names and tasks), Enter opens the session whose name matches best. Previously it opened the top row, so if you're used to that, check which session Enter will pick.